A middle school science coach once got a handout from another tool that opened nearly blank, and she wants to know whether anything checks the files before a lesson built with Claude for Teachers is handed over.

The `k12-lesson-plan-creation` skill in the anthropics/k12-teacher-skills repository includes such a check on its Word path, the route where every document is an editable Word file. First Claude runs the render script:

```bash
bash scripts/render_all.sh lesson.json "$OUTPUT_DIR"
```

The skill then tells Claude to list `$OUTPUT_DIR`, the output folder, and confirm that every document has both its `.docx` and its `.html` file. If either one is missing or tiny, Claude is to rerun the script. The `.html` file is a working file that the teacher is not shown, but it is part of the check.